Leila develops a desktop app that launches Model Context Protocol (MCP) servers as local processes over STDIO. Some servers her users install are recent and some are older, and she wants to learn what a server supports before committing to a protocol version.

The `server/discover` RPC, added in MCP specification revision 2026-07-28 (SEP-2575), fits this need. Servers on that revision MUST implement it, and through it they advertise their supported protocol versions, their capabilities and their identity. Calling it is optional for clients: a client MAY call `server/discover` before any other request to select a version up front, or use it as a backward-compatibility probe on STDIO. Leila's app sends `server/discover` right after launching a server and uses it as that probe. Anyone writing a server for revision 2026-07-28 has to provide the method.